Claude Mythos 5.2, Claude Mythos 5.1, and Claude Mythos 5 can use programmatic tool calling, meaning they can write code that invokes your tools within a code execution container. In the Messages API, the three models are listed for it on the Claude API, Claude Models on Google Cloud (Anthropic managed), and Microsoft Foundry (hosted on Anthropic). Claude Platform on AWS is the exception: it offers the feature, but none of these Mythos versions is listed for it there.